A recipe and meal-planning chatbot runs on Claude Sonnet 5. Its developer wants to unlock a grocery-ordering tool once the user links a store, without editing `tools` and invalidating the prompt cache.

Mid-conversation tool changes, a beta Claude API feature that adds and removes tools between turns while the cached prefix survives, does this job, but Claude Sonnet 5 does not support it. The supported models are:

- Claude Opus 5, Opus 5.6, Opus 5.5 and Opus 4.8
- Claude Fable 5, Fable 5.1 and Fable 5.2
- Claude Mythos 5, Mythos 5.1 and Mythos 5.2
- Claude Sonnet 5.6 and Sonnet 5.5
- Claude Haiku 5.5

To use the feature, the chatbot has to move to one of these, for example Claude Sonnet 5.5 or Claude Sonnet 5.6, and send the beta header `inline-tools-2026-09-15` or `mid-conversation-tool-changes-2026-07-01`.